# When `preferredDisplayMode` doesn't move an MCP App view

A view is one rendered instance of an MCP App's UI in Claude. On the web and in Claude Desktop, a view can appear inline in the conversation, in the side panel next to the conversation, or full screen over the chat area. A server asks Claude to open a view in the side panel without a click by setting `preferredDisplayMode` to `fullscreen` in `_meta.ui` of the view's `ui://` resource.

The field states a preference, and Claude doesn't always act on it. Cases in which the view remains in the conversation include these:

1. **Other content occupies the panel.** A file, an artifact, or a view from a different connector is already showing there.
2. **The user dismissed the connector's view.** Earlier in the same conversation, they closed the side panel while one of your connector's views was in it. This case ends when they open one of your connector's views with the expand button or reload the page.
3. **The panel is unable to open.** The window may be narrow, or the conversation may have no side panel. Not every organization or conversation has one.
4. **The view never declared support for `fullscreen`.** The view's script passes an `availableDisplayModes` list to the MCP Apps SDK's `App` constructor, and that list leaves the mode out.

The first three cases depend on the user and their surroundings, and the fourth depends on the developer's code. A view that passes `{ availableDisplayModes: ["inline"] }` stays in the conversation even though its resource prefers `fullscreen`, and Claude shows no expand button above it. A view that passes no list isn't affected by the fourth case, because Claude treats it as supporting both modes.